**`canUseTool` runs after earlier permission checks**

In the Claude Agent SDK, the `canUseTool` approval callback (`can_use_tool` in Python) does not see every tool call. The permission evaluation flow consults deny rules, the permission mode, and allow rules first, and any of those steps can allow or deny a call before the callback runs. File reads inside the working directories are one example of calls that run without it. A `PreToolUse` hook can check such calls, and it is able to allow, deny, or modify them.